**I want my little terminal app to print whatever my Claude Managed Agents agent says. I tried `print(event)` in Python and it's a mess. Which part is the reply?**

Look for events whose `type` is `agent.message`. The text isn't a single string on the event: `event.content` holds blocks, so loop over them and read `block.text` from each block whose `type` is `"text"`.

```python
with client.beta.sessions.events.stream(
    session_id=session.id,
) as stream:
    for event in stream:
        if event.type == "agent.message":
            for block in event.content:
                if block.type == "text":
                    print(block.text, end="", flush=True)
```

Keep the `block.type == "text"` check before you touch `block.text`. The same stream also carries tool events such as `agent.custom_tool_use` and status events such as `session.status_idle`, which need their own branches in a complete loop.